**Does self-hosting the sandbox make Managed Agents ZDR-eligible?**

*Since the sandbox runs on my machines, I've been assuming zero data retention applies to my Claude Managed Agents sessions and their memory stores. Right?*

Self-hosting alone doesn't make it so. Claude Managed Agents (beta), including memory stores in self-hosted sandboxes, is not eligible for zero data retention (ZDR). There is one exception: self-hosted Managed Agents under Legacy ZDR. If you aren't under Legacy ZDR, running the sandbox yourself leaves the status at not eligible.

Keep in mind that sessions are stateful resources. A session's transcript persists until you delete it, so removing transcripts is a step you take yourself. This data-handling status covers the `/v1/agents`, `/v1/sessions` and `/v1/environments` endpoints on the Claude API.